**The `name` of a federation rule**

`name` is a federation rule's slug identifier in the Claude API, made of lowercase letters, digits and hyphens. The example 200 response of Update Federation Rule shows the slug `prod-deploy-pipeline`, which follows that format. As a body parameter, `name` has a minimum length of 1 and a maximum of 255, and it must be unique within the organization; a duplicate returns 409.

```json
{
  "name": "prod-deploy-pipeline"
}
```